A backend engineer is writing a cleanup job that removes old Claude spending caps and logs which one was removed. The reply to each removal shows the same identifier twice under different names, and he is unsure which to record.

Deleting a spend limit through the Claude API's beta Spend Limits API, with `DELETE /v1/organizations/spend_limits/{spend_limit_id}`, returns a `SpendLimitDeleteResponse` object with these fields:

```
type: "spend_limit_deleted"
spend_limit_id: string
id: string
```

The `type` field holds `"spend_limit_deleted"`. The `spend_limit_id` field is the ID of the deleted spend limit. The `id` field always has the same value, but it is deprecated in favor of `spend_limit_id`. His job should therefore read and log `spend_limit_id`. Any older code of his that reads `id` gets an identical value and can switch to the newer field name with no change in the logged result.